The advisor strategy, in which Sonnet or Haiku executes a task and Opus advises, inverts a common sub-agent pattern, according to Anthropic's April 9, 2026 announcement. In that common pattern, a larger orchestrator model decomposes the work and delegates it to smaller worker models. Under the advisor strategy, a smaller and more cost-effective model drives the task and escalates when needed, with no decomposition, worker pool or orchestration logic. Frontier-level reasoning is applied only when the executor needs it, and the rest of the run stays at executor-level cost.